**Need a visible / not-visible list for a TLS-intercepting forward proxy in front of a Claude Enterprise MCP tunnel. What goes in each column?**

The visible column depends on which connections you let the proxy inspect.

- **Visible under either choice:** any setup token.
- **Visible only when the proxy inspects all connections:** the connect token and your tunnel hostnames. Exempting the tunnel client from inspection is what hides the connect token.
- **Not visible under either choice:** MCP requests and responses.

MCP traffic stays unreadable because it is wrapped twice. Inside the connection that the forward proxy inspects, a second TLS session runs between Anthropic and `mcp-proxy`, the tunnel stack's own proxy, and the requests and responses travel in that inner session.